`RESUME-LINK` is the log line with which the Claude Cookbook's scheduled repository reviewer (Claude Agent SDK, Python) proves session continuity. It holds three fields. `same_session` shows that both runs share one session, meaning the resume worked. `prior_review_id_echoed` shows that the follow-up named the first review's id. `recalled_findings` counts how many of the first run's finding ids came back. When all three hold, the reviewer answered from its earlier review; when one fails, a `RESUME-LINK-BROKEN` marker prints on its own line.